Switching off Claude's monthly recap leaves a user's daily-time nudge and reserved time windows in place. A person who has never looked at the recap can still configure both, through Settings > Wellbeing or, in the older layout, Settings > Time and focus. The recap is separate from these two controls, break reminders and quiet hours, which Free, Pro, Max, and Ultra users have in beta.